Before writing any reporting code, a newly hired systems administrator at a law firm wants a quick terminal check that he can see which connectors colleagues use with Claude. He has an API key in an environment variable but is unsure where it belongs in the request.

Get Connector Usage, a beta organization analytics endpoint, returns per-connector usage metrics sorted by connector name. A basic request passes the API key as a Bearer token in the `Authorization` header:

```bash
curl https://api.anthropic.com/v1/organizations/analytics/connectors \
    -H 'anthropic-version: 2026-10-21' \
    -H "Authorization: Bearer $ANTHROPIC_API_KEY"
```

The method is `GET`, and the example also sends the optional `anthropic-version` header. Two conditions apply: the organization must be on a Claude Enterprise plan, and the key must have the `read:analytics` scope. A 200 response contains a `data` array and a `next_page` cursor.